Activity copying in the Compliance API Activity Feed is limited to three groups: sign-ins and sign-outs, failed sign-ins, and security setting changes. A copy is an extra entry, recorded for a linked organization, of an activity that was recorded once for the parent organization. The first group has four types: `sso_login_succeeded`, `magic_link_login_succeeded`, `social_login_succeeded`, and `user_logged_out`. Copies of these four go to the organizations of the member who signed in or out. No activity type outside the three groups is copied.